**Q: Our parity tests are nearly all green. Can I save time by starting the post-parity cleanup from the Claude Code Migration Kit while Step 6 finishes?**

No. In Anthropic's Claude Code Migration Kit (GitHub repository anthropics/code-migration-kit-with-claude-code), the prompt `prompts/06-post-parity.md`, titled "06 — Post-parity burndown", runs only after the Step 6 done-gate and never alongside it. That gate has two conditions: every parity test passes, and the original test suite has been re-run clean on the original code. Both counts must be documented. The Step 6 report containing those two counts is the prompt's stated prerequisite, so "nearly all green" does not qualify. Finish Step 6, record both counts in the report, and then start the burndown.